**What `encrypted_code_execution_result` carries**

An `encrypted_code_execution_result` in the beta Messages API of the Claude API holds the output and exit code of Python code that Claude ran with the code execution tool, sent back in a later request. Standard output is in encrypted form, so the object has `encrypted_stdout` and no `stdout`. It also includes `stderr`, `return_code` and a `content` array of `code_execution_output` entries, each with a `file_id`.

```json
{
  "type": "encrypted_code_execution_result",
  "encrypted_stdout": "<encrypted standard output>",
  "stderr": "",
  "return_code": 0,
  "content": [{"type": "code_execution_output", "file_id": "<file id>"}]
}
```